# Design note: the three inputs behind a customized Claude plugin

Customizing a plugin, Claude's package of skills and connectors for a role, draws on three inputs. **Tools** wire the plugin to connectors. **How the team works** covers the defaults and standards that a new teammate would need, including what things are called, what counts as done, and when something gets escalated. **Reference documents** are examples of finished work, such as last quarter's close package, a brand guide, a redline that landed, or a memo template. Claude reads them and writes the relevant patterns into the skills so that future output matches the team's formats.

Three pre-built plugins show the pattern.

**Legal.** The tool is a document store. The standards are positions by clause type: acceptable, negotiated, or escalated. The references are past redlines and a fallback clause library. Afterwards `/triage-nda` screens term, jurisdiction, and carveouts against the team's defaults, while `/review-contract` marks deviations from those positions with the team's severity labels.

**Finance.** The tool is an ERP or data warehouse. The standards are the chart of accounts, materiality thresholds, and close calendar. The references are last period's close package and the memo template. Afterwards `/reconciliation` delivers workpapers in the team's format, and `/variance-analysis` breaks results down by the team's drivers and flags items that cross its thresholds.

**Marketing.** The tools are a CMS and analytics. The standards are audience segments, channel mix, and the style guide. The references are brand guidelines and past campaigns that performed. Afterwards `/draft-content` adopts the team's voice and formats, and `/campaign-plan` produces briefs aimed at its audiences and channels.